**Usage credits and account deletion**

Usage credits that remain when a Claude account is deleted are forfeited, and no refund is issued for them. These are the credits that Pro, Max, and Ultra subscribers buy to keep working at pay-as-you-go pricing after reaching their included limits. Anyone planning to delete their account should use the balance first. Closing an account with the Start fresh option is handled differently: credits bought directly from Anthropic are refunded in that case.